An operations engineer at a logistics firm has a fresh Zoom access token and wants to confirm from a terminal, before writing any application code, that she can pull a few account users. The GraphQL reference in the rest-api skill of the partner-built Zoom plugin (in anthropics/knowledge-work-plugins) shows how to do it with cURL against the Zoom GraphQL API, which is in beta.

She sends a POST to the single endpoint, with a bearer token header and a JSON content type. The body is a JSON object whose `query` field holds the GraphQL query as a string:

```bash
curl -X POST https://api.zoom.us/graphql \
  -H "Authorization: Bearer ${ACCESS_TOKEN}" \
  -H "Content-Type: application/json" \
  -d '{
    "query": "query { users(first: 10) { edges { node { id email } } } }"
  }'
```

This asks for the first ten users and only their `id` and `email` fields.